**Glossary: terms in a preserved-thinking migration report**

These terms apply to Claude API integrations on models with preserved thinking, including Claude Fable 5.2, Opus 5.5+ and Sonnet 5.5+.

**Preserved thinking.** A `thinking` block's `signature` records the model that produced it and the conversation before it: the `system` prompt, the `tools` and the messages. The API requires a match when the transcript returns.

**Break.** An edit to something already sent that invalidates every thinking block after it. Breaks are counted per conversation.

**Causes found.** The table of edits that break thinking. Its seven columns are Pattern, Site (file:line), Traffic class, Deliberate?, Conversations affected, First-break turn and Reasoning lost (turns).

**Reasoning lost.** The turns of reasoning that a cause costs. It is the sort key, and the table's caption reads "ranked by reasoning lost".

**`model_binding_mismatch`.** The marker for a conversation sent to a model that cannot read its earlier thinking blocks. A separate model check decides whether the current model can read a block at all.

**Reasoning lost by routing.** The part of the report reserved for those conversations. It gives the turns affected and recommends a routing decision.

**`prefix_binding_mismatch`.** The entry that the production alert watches. The alert fires on the first one per conversation and ignores the count.

**Report order.** The report opens with scope, traffic classes, platform and model, enforcement status and quality bar. The baseline follows, then causes found, changes, causes measured and decided, and reasoning lost by routing. Production setting, CI replay and alert come second to last, and the next step or approvals needed come last.